`Mcp-Method` is the HTTP header that mirrors the JSON-RPC `method` field under Model Context Protocol (MCP) SEP-2243, created 2026-02-04 for the Streamable HTTP transport. The conformance tests of this proposal treat the header's name and value differently. The name is case-insensitive, while the method value is case-sensitive:

```http
mcp-method: tools/call
MCP-METHOD: tools/call
Mcp-Method: TOOLS/CALL
```

A server MUST accept the first and second lines and MUST reject the third. The SEP is Final and kept as a historical record; the current MCP specification is authoritative.